**Q: What is `ant apply` for, and does it replace my application code when I use Claude Managed Agents?**

It replaces only part of it. `ant apply` is a CLI command that syncs agent and environment definitions kept as version-controlled files, and this is the recommended way to manage those two kinds of object.

The work splits into two planes. The control plane means creating and updating agents and environments, and the CLI owns it. The data plane means running sessions, and your application owns that: in Python, it calls `client.beta.sessions.create` with the agent ID you stored.

In-code creation with `client.beta.agents.create` is still available when you must provision programmatically. In production that call belongs in setup rather than in the request path.